Tone, as the Brand Voice plugin's brand-voice-enforcement skill defines it, is HOW the brand speaks in a given moment. It is made up of formality, energy and technical depth. Unlike voice, which is the brand's unchanging identity, tone adapts to context. The Tribe AI plugin for Claude Cowork compares this to a person adjusting their tone for a friend, a CEO or a large audience.